Code ported from an earlier Claude model may set a manual budget through `budget_tokens`, the mode known as extended thinking. Claude Fable 5.1 does not offer that mode, and its thinking is always on. The model works out for itself how much thinking a request needs, and the developer influences the depth by choosing an `effort` level. This arrangement is called adaptive thinking, the sole thinking mode on Claude Fable 5.1.